A security champion is drafting a slide for her team on how their code scanner works. Her draft says the agents hunting for bugs look at reachability, impact and defenses, and she wants to check that before presenting.

The draft mixes up two groups. In the Claude Security plugin for Claude Code, researchers find candidate vulnerabilities and a verification panel votes on them, and each group works through its own kind of lens, or angle of review. A researcher's lens is a vulnerability category: either one category, or every category its group kept. A panel voter's lens is reachability, impact or defenses.

The plugin's `report-spec.md` tells the writer of `CLAUDE-SECURITY-RESULTS.md` never to give the panel's three lenses as the researchers'. Her slide should move those three words to the panel.